The anonymization pass in the hiring-screener skill (Anthropic's small-business plugin) strips identifying details such as names and schools from an application before scoring, but it leaves employer names visible. The skill acknowledges that employers carry some signal. It keeps them anyway because a resume without the companies is unreadable and the work described is the whole point. The judgment is to be about the work done there, not the brand.